Tomás administers the integrations for a site reliability group, and he knows that some of their credentials have only partial access. He worries that an assistant placed in the incident channel will behave as though it can see everything.

Phase 0 of Anthropic's On-Call Kit, called Discover, deals with this first. It probes the connections that the channel has and produces `STACK.md`, the generated file that maps each capability, such as the metrics source or the pager, to the tool that is actually connected.

The kit's fictional web-shop example shows how a permission failure is handled. That channel had four connections. The probe found that the pager credential could read incidents but got a 403 when listing services, and this was recorded as a gap rather than papered over. The phase took about 10 minutes in that example.